Keeping a Zoom RTMS transcript in English, with no automatic language switching, requires naming the language and disabling Language Identification. English has language ID 9, which goes in `src_language`, and Language Identification is switched off with `enable_lid: false`. The text content type is 5. The partner-built Zoom plugin in Anthropic's knowledge-work-plugins repository combines these three settings in its example of a complete media configuration, as the `transcript` block of `mediaParams`:

```javascript
transcript: {
  content_type: 5,  // TEXT
  src_language: 9,  // English
  enable_lid: false
}
```